**Reran the export for my `ant` CLI admin token and I'm still getting 401. What now?**

Sign in again, then export once more. The admin token in `ANTHROPIC_AUTH_TOKEN` is short-lived, and nothing renews it inside the variable, so 401 responses eventually appear. The first remedy is the one you tried: rerunning the `export`, which gets a new token if the old one has expired.

Since the 401s continued, repeat the same `ant auth login` command that you originally used and follow it with the `export`:

```bash
ant auth login --profile admin --admin
export ANTHROPIC_AUTH_TOKEN=$(ant auth print-credentials \
  --profile admin --access-token)
```

If your original sign-in had `--scope "org:admin"` in place of `--admin`, use that version again.